**Do public plugins in Claude's directory carry any kind of label, or do they all look alike?**

They carry a label. In the directory on Claude's Plugins page, a public plugin shows one of two: Verified or Community. These directory labels arrived with the unified Plugins page, which replaces the separate Skills, Connectors, and Plugins tabs and is available on the web and in the Claude Desktop app.

You'll find them now on Free, Pro, Max, and Ultra plans. On Team plans the page rolls out gradually starting November 30, 2026, and Enterprise plans receive it in the following weeks.